**How can I tell whether the person who saw member-level findings in a Smart Report was an admin or just someone it was shared with?**

Read `admission_arm` on the `claude_insights_report_attribution_viewed` activity from the Compliance API (`GET /v1/compliance/activities`). This optional field states how the viewer was admitted to the attributed rendering, the view that links findings to identified members. `"admin"` means an organization admin. `"delegate"` means a member allowed to run reports on a limited scope. `"share_recipient"` means a member the report was shared with. A fourth value, `"unspecified"`, is also possible. Events recorded before the field existed don't have it set, and the field is nullable, so older entries can't answer the question through `admission_arm`.